Does an existing computer use integration keep working when only the Haiku model is swapped? On the Claude API and Google Cloud it does not, if the integration was written for Claude Haiku 4.5 and the new target is Claude Haiku 5.5. This is a breaking change. The newer model needs a specific toolset for computer use on those platforms, and its identifier is `computer_toolset_20260801`.